The learning-output-style plugin defines six kinds of code that Claude is to ask the user to write. They are business logic with multiple valid approaches, error handling strategies, algorithm implementation choices, data structure decisions, user experience decisions, and design patterns and architecture choices. Anthropic's README for the plugin lists them under the heading "When Claude requests contributions."